**Testing a policy-grounded support bot on harder cases**

A support chatbot that answers from company policies should cope whether a customer's question is covered, only partly covered, or not covered by those policies. That expectation appears in the plan `claude-sonnet-5-5` wrote for synthetic test data in the Claude Cookbook notebook "Generate synthetic test data for your prompt template", which uses the Claude API's Python SDK. To make each test case more useful, the plan calls for generated policy documents to contain a few exceptions and conditions, which it terms edge-case details. A restocking fee that applies only above a weight limit is one example.